**Once Claude has found the tool it needs through tool search, can my follow-up requests drop the search tool and the other deferred definitions?**

Keep them all. Each later request to the Claude API sends the same `tools` array: the tool search tool plus every deferred definition (those marked `defer_loading: true`). The assistant's content also goes back unchanged, including the `server_tool_use` block that records the search call and the `tool_search_tool_result` block that holds its results.

The history matters because the API expands `tool_reference` blocks, the pointers to discovered tools, throughout the whole conversation. A tool discovered in an early turn therefore stays usable, and Claude can call it in later turns without running another search.